**New here. How do I stop Claude from inventing a category that isn't in my dropdown?**

*My form has `billing`, `shipping`, and `returns`, and I get JSON back from the Claude API.*

Use structured outputs, the Claude API feature (`output_config.format`) that makes a response follow a schema, and give the category field an `enum` that lists your three values. The `enum` limits that value to the fixed options.

One exception depends on the model: on Claude 5.5 and earlier models, the restriction holds apart from capitalization, so don't count on the `enum` to fix letter case there.

End `messages` with a `user` message for this request. A final `assistant` message is a prefill, and pairing one with `output_config.format` returns a 400 error even on Claude 4.5 and earlier models, which otherwise accept prefills.